# How a Claude Tag channel reports where its settings come from

The Anthropic Terraform provider, which is in public beta, includes a data source named `anthropic_beta_claude_tag_slack_channel`. It reads a Slack channel set up for Claude Tag. Two of its read-only blocks work as a pair: `settings` holds the values, and `sources` records the settings level behind each value. When the optional argument `include_inherited` is `true`, `settings` holds what applies in the channel once the levels above it are taken into account, and every member of `sources` names the level a value comes from.

The `sources` block has one member for each setting, six in all: `enabled`, `environment_id`, `guest_policy`, `instructions`, `model` and `reply_mode`.

For `enabled` (whether Claude is on) and `environment_id` (the environment or self-hosted runner pool that Claude's sessions run in), the nearest settings level that sets the value decides it. Both `sources.enabled` and `sources.environment_id` describe the possible levels through an identical set of six read-only nested attributes:

- `default`
- `slack_channel`
- `slack_default`
- `slack_grid_channel`
- `slack_parent_channel`
- `slack_workspace`

Instructions follow another rule, because they add up: the text from every level that sets them is joined, broadest first. The shape of `sources.instructions` matches this behavior. It is an Attributes List rather than a single object, and it holds every settings level that contributes text to `instructions`. The entries run from the broadest level onward, in the same order in which the text is joined. If no level contributes any text, the list is empty. The other five members of `sources` are typed as Attributes, and each describes the one level its value comes from.